# Questions and answers: advising the newest Claude executors

In the Claude API advisor tool (beta), the executor (top-level `model`) does most of the generation and consults an advisor (the tool definition's `model`) for planning.

**Can Claude Sonnet 5.6 advise itself?** Yes. It belongs to a group of executors, with `claude-opus-5-6`, `claude-opus-5-5`, `claude-opus-5`, `claude-fable-5` and `claude-mythos-5`, that accepts nine advisors: `claude-mythos-5-2`, `claude-fable-5-2`, `claude-mythos-5-1`, `claude-fable-5-1`, `claude-mythos-5`, `claude-fable-5`, `claude-opus-5-6`, `claude-opus-5-5` and `claude-opus-5`. Within the group, only a `claude-sonnet-5-6` executor also accepts `claude-sonnet-5-6`. The Opus 5.6 advisor requires data retention; organizations that don't meet the requirement get a 400 and should use `claude-opus-5-5`.

**What about Sonnet 5.5?** A `claude-sonnet-5-5` executor takes those nine plus `claude-sonnet-5-6` and `claude-sonnet-5-5`. Opus 4.8, Opus 4.7, Opus 4.6, Sonnet 5 and Sonnet 4.6 advisors return a 400. Each accepted advisor replies with the encrypted `advisor_redacted_result`.

**Can an Opus model advise Fable 5.1?** No. `claude-fable-5-1` and `claude-mythos-5-1` executors accept four advisors: `claude-mythos-5-2`, `claude-fable-5-2`, `claude-mythos-5-1` and `claude-fable-5-1`.

**Does a 5.1 advisor work under a 5.2 executor?** No. `claude-fable-5-2` and `claude-mythos-5-2` executors accept only `claude-mythos-5-2` or `claude-fable-5-2`. Anything else, `claude-fable-5-1` and `claude-mythos-5-1` included, returns a 400.

**Can I compel a consultation with `tool_choice`?** Eight executors reject forced `tool_choice`: `claude-opus-5-6`, `claude-sonnet-5-6`, `claude-opus-5-5`, `claude-sonnet-5-5`, `claude-fable-5-1`, `claude-mythos-5-1`, `claude-fable-5-2` and `claude-mythos-5-2`. With them, the prompt has to nudge the executor to call the advisor.